**Q: The probe script printed a "why:" line for a broken Claude conversation, but with `--stream` it printed none. Where does that line come from?**

`drop_block_probe.py`, which replays captured conversations to test preserved thinking on models such as Claude Fable 5.2, builds that line from the `anthropic-thinking-prefix-mismatch` response header. It prints two of the header's fields. `pattern` hints at the shape of the history edit, in the same words the request-diff script `prefix_diff.py` uses. `changed_validated` gives the first changed path in the request. The header can be missed on streamed responses, so `--stream` mode may show no "why:" line. Both fields are hints: the header is unpublished and may change or stop without notice.